**Q: Which ID am I supposed to rewind to in the Claude Agent SDK? I see UUIDs on lots of user messages.**

Only some of them count. With file checkpointing enabled, a checkpoint is created by each prompt your app sends to start a turn, and the restore point is the UUID of that prompt's user message, read as `message.uuid`. The stream also contains user messages that carry tool results. Those have a UUID as well, but it isn't a checkpoint, so don't save it as one. To see the UUIDs of your prompts in the response stream at all, set the `replay-user-messages` extra argument: `extra_args={"replay-user-messages": None}` in Python or `extraArgs: { 'replay-user-messages': null }` in TypeScript.